Everything works up to the last step in a brewery's batch-reporting service. The C# code sends Claude a request that uses an Agent Skill, a file is produced, and the developer holds its id. What remains is getting the actual contents so that the service can email the report to the head brewer.

With the Claude API C# SDK, retrieving a skill's output takes two calls. First, `client.Files.Download(fileId)` returns a response for that file id. Second, `ReadAsStream()` is called on that response, and the service reads the file from the resulting stream. Stopping after `Download` leaves the developer holding the response object, one call short of the stream.

Files API types for `client.Files` are in the `Anthropic.Models.Files` namespace. Agent Skills itself is non-beta and runs on `client.Messages.*` with `ContainerParams` and `CodeExecutionTool20260521`.